**How MCP tools are defined**

MCP tools are schema-defined interfaces that models can call in the Model Context Protocol. Each tool performs a single operation, and its inputs and outputs are typed and clearly defined. For validation, MCP uses JSON Schema. A `searchFlights` tool, for instance, does one thing, searching for available flights, and describes its `origin` input this way:

```json
"origin": { "type": "string", "description": "Departure city" }
```